**Unset `desktopHome` (Claude Desktop, third-party deployments)**

`desktopHome`, when left unset, was changed in Claude Desktop v4.29.0 (2026-10-27) to open Unified Claude at launches after 12:00 PM PT on November 10, 2026. The change applied to third-party deployments and had one exception: with Cowork on, a set `chatSessionRetentionDays` without an equal `coworkSessionRetentionDays` keeps the current view. The same release made `chatTabEnabled` and `chatAdvancedFileAnalysisEnabled` have no effect where an unset `desktopHome` with Cowork on starts to open Unified Claude.